# Design note: Claude Code buttons on a team web page

A team keeps an internal web page that developers open on their phones, and it wants two buttons that lead into Claude Code in the Claude app for iOS and Android. Everyone on the team has Claude Code access, which `claude://` links require.

**Button one: "My sessions."** Its target is the shortest route:

```
claude://code
```

This brings up the Code tab on the session list, where a developer can choose which session to continue. No ID or parameter is needed.

**Button two: "Fix the failing test."** This button should start new work with the context already filled in:

```
claude://code/new?q=Fix%20the%20failing%20test&repo=anthropics%2Fclaude-code&branch=main
```

The link opens the new-session composer with the task text prefilled, the GitHub repository `anthropics/claude-code` pre-selected, and the `main` branch chosen. The repository is pre-selected only for developers who have it in their connected GitHub account; for others, the app ignores `repo`.

**Developers without the app.** A few people haven't installed the Claude app on their phones. For them the page can use universal links, web addresses under `https://claude.ai/code/...` that reach the same Code routes. They can point to the new-session composer, an existing session, or the composer prefilled with a repository, branch, and prompt text, so button two has a universal-link counterpart. On a phone with the app, the operating system opens the app; on one without it, the browser opens the link.